Ingrid follows an older internal guide for getting several Claude Code agents to work together on a data pipeline. The guide's first step is to create a team, but the tool it names is nowhere to be found.

Her guide predates Claude Code 2.1.178, which removed the `TeamCreate` and `TeamDelete` tools from agent teams. With this environment variable set, every session now has one implicit team:

```bash
CLAUDE_CODE_EXPERIMENTAL_AGENT_TEAMS=1
```

No setup step is needed. Teammates are spawned directly with the Agent tool's `name` parameter. The Agent tool's `team_name` parameter is still accepted but is ignored, so passing it as the old guide suggests has no effect. Ingrid can delete the create and delete steps from the guide, keep the environment variable, and describe spawning each teammate through `name`.